**`search_meetings` and AI Companion retrieval**

`search_meetings` is one of four tools on Zoom's hosted MCP server, which the partner-built Zoom plugin in Anthropic's knowledge-work-plugins repository bundles for Claude. According to the plugin's `zoom-mcp` skill, the tool uses AI Companion retrieval rather than a plain metadata filter. The same skill tells Claude to treat the live MCP server as authoritative for two things: the schema of the responses and the behavior of scopes.